Dmitri inherited a three-year-old inventory system when its author left the company. He would like to use a staged build workflow for future changes, but the early stages of such workflows seem meant for projects that don't exist yet.

Aqua, a plugin in the Claude marketplace, has a separate way in for this case. `aqua-adapt` is stage 1 of AQUA (AI-powered Quality & Unified Application Engineering) for existing code, and it is used in place of three stages: Discover, Deploy and Init. It surveys the code and brings the existing project into AQUA, so that work continues as if AQUA had built it. Dmitri therefore starts with `aqua-adapt`, not `aqua-discover`, and doesn't go through Deploy or Init as a new project would, since the adapt stage stands in for them.